Each session that a Claude Code self-hosted runner executes starts as a spawned process, and by default that process is the runner's own binary. An operator who wants a wrapper script or a different binary to launch instead passes its path with `--exec-path`, or sets `SELF_HOSTED_RUNNER_EXEC_PATH` in the runner's environment. The runner belongs to self-hosted environments, a public beta for Team and Enterprise plans that runs Claude Code cloud sessions on the organization's hosts.

```bash
export SELF_HOSTED_RUNNER_EXEC_PATH=/opt/runner/start-session.sh
```